A marketing coordinator needs a chart with six series, all in shades that match the company's one brand color. Another week she has a fixed list of approved colors instead. The chartkit function `palette(n, base)`, from the graphing skill in the claude-tag-data-viz plugin (anthropics/claude-tag-plugins), covers both cases. It returns n colors, and the `base` argument decides how they are chosen. With no base, it cycles the default series colors. With a hex color as base, it builds a ramp from that color, which suits the six brand shades. With a list as base, it cycles through the list, which suits the approved set. The skill has Claude pass brand colors to `palette(base=...)` or use them directly in the plotting code.